**One `multiagent` block, three places to write it**

Claude Managed Agents (beta) lets an agent run dynamic workflows: the agent writes a plan for a large job, and other agents carry out the pieces in their own threads. The capability lives in the agent's `multiagent` setting, which has the same shape whichever tool defines the agent.

Python SDK, as an argument to `client.beta.agents.create`:

```python
multiagent={"type": "multiagent_20261001", "workflows": {"type": "enabled"}},
```

TypeScript SDK, as a property passed to `client.beta.agents.create`:

```typescript
multiagent: { type: "multiagent_20261001", workflows: { type: "enabled" } },
```

An agent file for `ant apply`, inside the YAML frontmatter (other keys omitted here):

```yaml
---
multiagent:
  type: multiagent_20261001
  workflows:
    type: enabled
---
```

The two SDK forms depend on the installed release. The release that introduces dynamic workflows defines the type `BetaManagedAgentsMultiagent20261001Params` for this block, under that name in both Python and TypeScript, and it has a type for each `workflow_run.*` event as well. For Python the minimum version is 1.13.0. The SDKs also set the `managed-agents-2026-04-01` beta header automatically on `client.beta.agents.*` and `client.beta.sessions.*` calls.

None of the three forms launches anything. They configure an agent that is able to start runs, and the API has no call that starts one. A client describes the job in a `user.message`, and the agent then writes the workflow and makes its own decision about whether a run is needed. When someone wants a run for a particular job, they can ask for it in the text of that `user.message`. `workflows` defaults to enabled on the `multiagent_20261001` type, but it should still be written out, as in each snippet above.